Lucía's reporting script crashes on some records of members approving app connections. It assumes that every app identifier starts with `clid_` and appears in her company's own list of registered apps.

Both assumptions are wrong. On the `platform_oauth_connection_granted` activity from the Claude Compliance API (`GET /v1/compliance/activities`), `oauth_client_id` is the OAuth client ID of the app that the connection was granted to, and it comes in two forms. One is a tagged ID (`clid_…`), which may belong to an app that another organization registered. The other is an untagged UUID with no prefix.

Lucía removes the prefix check and stores the value as a plain string. She also lets the lookup against her company's app list return nothing, since a valid `clid_…` value can point to an app registered elsewhere.